The reminder project in Claude Academy's "Claude with Amazon Bedrock" course gives Claude three tools, each implemented as a Python function. `get_current_datetime` gets the current date and time. `add_duration_to_datetime` handles date arithmetic, adding a duration to a date and time. `set_reminder` creates the reminder, although the provided version only prints output. The project begins with `get_current_datetime` working alone, and the other two tools are added afterward to complete it.